"Stable" is the release status of PDF support, the Claude Platform feature for extracting text, analyzing charts, and understanding visual content in PDF documents. Model coverage is complete among current models: all active Claude models support PDF processing. The list of supported models spans several families and includes `claude-opus-5-6`, `claude-sonnet-5-6`, `claude-haiku-5-5`, `claude-fable-5-2`, and `claude-mythos-5-2`, along with earlier versions such as `claude-opus-4-8` and `claude-haiku-4-5-20251001`.